The Scientific Problem Selection skill, a workflow that helps scientists choose high-impact problems, is available in both Claude.ai and Claude Code, and each has its own installation route. In Claude.ai, the scientific-problem-selection skill is downloaded as a ZIP file and then uploaded. In Claude Code, it is installed through plugin commands:

```
/plugin marketplace add anthropics/life-sciences
/plugin install scientific-problem-selection@life-sciences
```